**Timeouts and retries in the Anthropic Python SDK**

Two settings govern how a Claude API client from the `anthropic` Python package handles slow or failing requests: `timeout` and `max_retries`.

Unless told otherwise, the client allows a request 10 minutes. A float replaces that default and is read as seconds, so the first client below has a 20-second timeout. Finer control comes from an `anthropic.Timeout` object, which carries separate `read`, `write` and `connect` values alongside its first argument.

```python
import anthropic

client = anthropic.Anthropic(timeout=20.0)

client = anthropic.Anthropic(
    timeout=anthropic.Timeout(60.0, read=5.0, write=10.0, connect=2.0),
)
```

The exception for a timed-out request is `anthropic.APITimeoutError`. A timeout is also subject to retrying: the SDK tries the request again as far as `max_retries` permits.

Timeouts are one of several failures that the SDK retries without any code from you. Connection errors qualify, as do HTTP responses with status 408, 409, 429, or any status of 500 and above. Attempts are spaced with exponential backoff, meaning that the wait grows from one retry to the next. The default count is 2 retries.

Because the two settings interact, read them together. A client with `timeout=20.0` and the default retry count does not necessarily give up after 20 seconds, since a timed-out attempt can be followed by up to two more, with backoff in between.